With a silent subject on screen and narration playing over the picture, mouth movement cannot be what changes from segment to segment. The progression has to show in where the subject looks, how they hold their body, and what happens to props. That is the rule for voiceover commercials in the narrative-arc reference of QuickDesign's skill, which asks every multi-segment video to follow a three-beat storyline of open, reveal and close.